**I'm testing my Claude search agent with questions about famous companies and people, and it gets them right. Does that prove retrieval works?**

Not by itself. Cases about real, named entities may be answerable from parametric memory, the knowledge a model already holds from training, even when you meant them to test retrieval or tool use. A right answer about a famous company could come from recall with the search contributing nothing. If the goal is to learn whether the model can do the work, choose subjects that are obscure or synthetic enough that recall alone doesn't carry the case. For each question, ask whether a well-read model could answer it without performing the intended lookup.